Spotting an underserved corner of a market, or the place where your own differentiation is strongest, is the aim of one exercise in the `/competitive-brief` skill. The two dimensions that matter most in that market become the axes of a 2x2 matrix, and competitors are plotted across its four quadrants. The marketing plugin in Anthropic's knowledge-work-plugins GitHub repository names this chart the Positioning Map.